**Telling whether the Compliance API is on**

Whether an organization has the Compliance API turned on is recorded in its Compliance Settings in the Claude API. After a call to Update Compliance Settings (`POST /v1/organizations/compliance_settings`), the returned settings object carries the answer: `{"type": "enabled"}` means that the Compliance API is on, and `{"type": "disabled"}` means that it is off. The field holding this value is named `state`.